Working on a shared document with other people is handled by four tools in one Claude marketplace plugin: `invite_collaborator`, `list_shared_with_me`, `read_shared_doc` and `propose_edit`. The same plugin also offers `draft_followup` and `whats_possible`. All six names come from the tool list of Docfarm, which hosts, shares and tracks content built with AI and lets teammates view, comment or edit.